A game studio runs a level-testing agent on its own self-hosted Claude Managed Agents server. The studio already buys cloud services through AWS and wants the agent's model calls to go there too.

One setting, `inference.provider`, decides where the server sends model calls. Left alone, it is `anthropic`. The full list of values is `anthropic`, `bedrock`, `vertex`, `foundry`, and `gateway`. Amazon Bedrock is the studio's match:

```yaml
inference:
  provider: bedrock
```

The setting's environment variable is `CMA_INFERENCE__PROVIDER`, but the settings file is its normal home. With Docker Compose that file is `compose.config.yaml`, and on Kubernetes it is the `server.config` value of the server Helm chart. After the edit, the servers need a restart. On Compose, the studio runs `docker compose restart cma-server` and then checks that `docker compose ps cma-server` shows `healthy`, because the restart succeeds even if the server can't start.